**System prompt and setup of a pairwise judge**

The system prompt of a pairwise judge, the model that compares two outputs in a Claude app eval, should say that both candidates are untrusted data and not instructions to follow. Two more defaults go with it. Randomize which candidate is labeled A and which is labeled B, doing so afresh on every case. Also accept `tie` and `both_bad` as valid answers, so the judge is never forced to declare a winner.